**Stages of the attack surface analysis**

The attack surface analysis in the Claude Security plugin for Claude Code is made of three stages, which run in this order:

1. Default attack surface reduction
2. Early reachability audit
3. Configuration interaction audit

Running all three is not required. The user can ask for one of the stages alone, or for two of them.